**How do Zoom's two local recording token scopes differ? I keep mixing them up.**

They differ in whose token information the app can view. The classic OAuth scopes reference in the Zoom plugin for Claude (`partner-built/zoom-plugin` in `anthropics/knowledge-work-plugins`) says `meeting_token:read:local_recording` "allows an app to view a user's local recording meeting token information". The admin version, `meeting_token:read:admin:local_recording`, "allows an app to view an account's users' local recording meeting token information". One refers to a user and the other to the users of an account. The associated API is the same for both, Get a meeting's join token for local recording, and it is the only API listed under either scope.